**Q: I set a variable for Claude Code yesterday, opened a new terminal today, and it's gone. Why didn't it stick?**

You most likely set it directly in the shell, and a variable assigned that way lasts only for that terminal session. A new terminal starts without it.

A variable placed in a Claude Code settings file behaves differently: it applies every time `claude` runs. Claude Code reads the value straight from the file, so it takes effect however `claude` was launched. Put it under the `env` key, for example in `~/.claude/settings.json`:

```json
{
  "env": {
    "API_TIMEOUT_MS": "1200000"
  }
}
```

The short rule is to use the shell for a value you need in one terminal session and a settings file for a value you want on every run.